A legal operations specialist is writing a cheat sheet of commands for his department's attorneys. Browsing the employment-legal plugin in Anthropic's claude-for-legal repository, he finds a file that describes the whole investigation process, and he wonders what an attorney types to run it.

Nobody types its name. The internal-investigation skill is a reference framework that other commands share, and its frontmatter, the settings block at the top of the file, says so:

```yaml
name: internal-investigation
user-invocable: false
```

Five commands load it: /investigation-open, /investigation-add, /investigation-query, /investigation-memo and /investigation-summary. Those five belong on his cheat sheet, and the skill itself does not, because it is not invoked directly. An attorney starting a new matter runs `/employment-legal:investigation-open`, and the shared framework is loaded along with the command.